**Q: My instinct is to prototype our agent on the most powerful Claude model and work downward later. Is that the recommended order?**

The recommended order runs the other way for most agent workloads. Begin with the newest Claude Opus model, leave effort at its default level, and measure the result on your own workload. If quality is lacking, try that model at higher effort.

Claude Fable 5.2, the frontier model, fits two cases: the work involves demanding reasoning or long-horizon agentic tasks, or your evals on the newest Opus at higher effort still fall short. Fable 5.2 also has data retention requirements, so check them before you try it. Whichever model you test, judge it on cost per completed task, since failed attempts are billed too.